**Q: My `values.yaml` says `connectTokenSecret: tunnel-connect`, but nothing called `tunnel-connect` exists yet. Who creates it in a Claude Enterprise MCP tunnel Helm setup?**

You do, before deploying. Create a dedicated namespace, then run the second command and paste the connect token when prompted. The token is piped to `kubectl` and stored under the key `connect-token`.

```bash
kubectl create namespace mcp-tunnel
(
  printf 'Connect token: '; read -rs TOKEN; echo
  [ -n "$TOKEN" ] && printf %s "$TOKEN" |
    kubectl -n mcp-tunnel create secret generic tunnel-connect \
      --from-file=connect-token=/dev/stdin
)
```

Run it in bash or zsh. Success looks like `secret/tunnel-connect created`. If your install has a name other than `mcp-tunnel`, use that name as the namespace in both commands.